Changing the base URL of the standard `Anthropic` client does not give it AWS request signing. A TypeScript or Python developer who aims that client at Claude in Amazon Bedrock (`bedrock-mantle`) gets bearer-token authentication and nothing else. If the requests have to carry an AWS SigV4 signature, the code must switch to the SDK's Bedrock Mantle client, which both languages call `AnthropicBedrockMantle`.

```typescript
import { AnthropicBedrockMantle } from "@anthropic-ai/bedrock-sdk";

const client = new AnthropicBedrockMantle({
  awsRegion: "us-east-1"
});
```